# Worked example: two teammates, one repository, different security-guidance results

Priya and Tomás clone a repository whose checked-in `.claude/settings.json` enables the security-guidance plugin, the Claude Code plugin that reviews Claude's changes for vulnerabilities:

```json
{
  "enabledPlugins": {
    "security-guidance@claude-plugins-official": true
  }
}
```

That setting covers local sessions, and each clone still needs a one-time install, so both of them run:

```bash
claude plugin install security-guidance@claude-plugins-official --scope project
```

**Finding an interpreter.** The plugin favors versioned commands, from `python3.13` through `python3.10`. When none exists it tries `python3`, `python` and `py -3`. Both laptops have only a `python3` that is version 3.9, so the plugin ends up with that one.

**First run.** The plugin's setup creates a virtual environment beneath `~/.claude/security/` and installs the Claude Agent SDK into it, using `pip` and the network.

**Priya, on first-party authentication.** Because her Python is below 3.10, her commit review is a single-shot review in place of the agentic one that reads surrounding code. A notice about the old Python appears once.

**Tomás, on Amazon Bedrock.** With a third-party provider, a group that also includes Google Cloud's Agent Platform, the model-backed reviews need the SDK themselves. His are skipped altogether. He also gets the one-time notice, since the Python version is the cause.

**A variation.** Suppose both had `python3.12` but were offline during the first run, so the SDK install failed. The outcomes would be identical: a single-shot commit review for Priya and skipped model-backed reviews for Tomás. The notice they saw earlier is tied specifically to an older Python being the cause.